Calendar reminders are the next feature for a museum ticketing vendor's internal tool. Staff who vouch for Claude security settings should get a nudge before their sign-off lapses, and the developer needs to know which date to use.

In Security posture, the claude.ai page that compares settings with Anthropic's recommended controls, these sign-offs are attestations. Saving one gives it an end date (`review_date`) that falls 90 days after the save. The person saving can choose to have no end date, and the attestation then gets none.

Adding 90 days to every save would produce false reminders, so the tool needs a branch for undated attestations. It should also expect earlier endings: someone can clear or change an attestation, and on an automatic or information-only control it ends when the current value changes.